# Four misconceptions about Agent Skills, corrected

Developers new to Agent Skills, the instruction-and-resource directories that extend Claude, often arrive with these assumptions. The loading behavior below applies on supported models such as `claude-opus-5`.

**"Every installed Skill puts its full instructions in the prompt."**
Loading is progressive. Take a custom Skill called `pdf-processing`, which is distinct from the pre-built `pdf` Skill. At startup the system prompt includes just this line:

```
pdf-processing - Extract text and tables from PDF files, fill forms, merge documents. Use when working with PDF files or when the user mentions PDFs, forms, or document extraction.
```

The instructions arrive only after a matching request, such as one to extract and summarize a PDF's text. Claude then runs `bash: cat pdf-processing/SKILL.md` and works from what it read.

**"Once a Skill is in use, all its files get read."**
The task decides. For that extraction request, Claude skips the Skill's `FORMS.md`. When a user asks for a PDF form to be filled in with the `pdf` Skill, Claude reads `/mnt/skills/pdf/SKILL.md` and then opens the file it points to, `/mnt/skills/pdf/forms.md`.

**"The document Skills must be configured on claude.ai first."**
No setup is required. The pre-built Skills are active when you create documents on claude.ai, which supports custom Skills as well.

**"Claude Code has the same document Skills."**
The pre-built PowerPoint, Excel, Word and PDF Skills are unavailable in Claude Code. It does support custom Skills, and the open-source Claude API skill ships with it.